Mei's team keeps all of its workloads on Google's cloud. She has just set up a new laptop and wants to call Claude through that cloud, but she has not yet signed the machine in and is unsure which step comes first.

Her route is Claude models on Vertex AI, and authentication with GCP, Google's cloud platform, has to happen before she accesses them. She runs this command in her terminal:

```bash
gcloud auth application-default login
```

The command authenticates her with GCP so that she can access resources, and it comes before any request to a Claude model on Vertex AI. This instruction appears in an evaluation answer in the Claude Cookbook guide "Retrieval augmented generation", published July 2, 2024, where the generated answer and the reference answer both gave this same command.